A quality engineer relies on Claude for work built on her plant's data. The plant is now hooking up another system, and she worries that everything she already uses will need rework to read the new feed.

With the Claude for Manufacturing plugin, it should not. The plugin's `custom-connector` skill maps whatever system it reaches onto the consolidated dataset schema, the shared layout that comes from the `data-consolidate` skill. The mapping target is defined in the plugin file `shared/contracts/consolidated-dataset.md`, which the skill refers to by this relative path:

```
../../shared/contracts/consolidated-dataset.md
```

Because the new system's data is fitted to that schema, no downstream skill has to change. This holds whichever way the system was reached, whether through an MCP server, an API wrapper, a database view, a Zapier bridge or a scheduled export.